Hannah runs a two-person landscape design studio and is answering a city's request for proposals (RFP). The response is due Friday afternoon through an online portal. She plans to keep polishing until the last hour and upload just before the cutoff.

The grant-rfp-writer skill in Anthropic's Small Business plugin advises against that plan with a short instruction: "Submit early." Its reasoning is that portal traffic on deadline day is a real and recurring cause of missed submissions, and there is no appeal.

Following the advice, Hannah moves her upload ahead of Friday. The skill's pre-submission check has to be run before anything is sent, including confirming that her portal registration is active, her credentials are tested, and the deadline is read in the solicitation's time zone. The owner's explicit approval follows, so those steps move earlier too.